Picking among Claude Code's review tools starts with what you want examined. For code that Claude is in the middle of writing, the tool is the security guidance plugin. For a review of pull requests, it is Code Review. For a multi-agent hunt for vulnerabilities across a repository or a set of changes, followed by patches you apply yourself, it is the Claude Security plugin, which is distinct from both of the others.